The `vault_ids` list is create-only in Claude Managed Agents. It names the vaults (stores of credentials that Anthropic manages for you) that a session will use, and it is sent beside `agent` and `environment_id` in the request that creates the session:

```json
{
  "agent": "agent_abc123",
  "environment_id": "env_abc123",
  "vault_ids": ["vlt_abc123"]
}
```

Although `sessions.update()` can replace an idle session's `agent.tools` and `agent.mcp_servers`, it has no way to alter this list afterward.